**Checklist before adopting server-side fallback**

*Architect here, doing a feasibility pass. Is this generally available, where does it run, and what do we need to send?*

Server-side fallback is still in beta and covers select models only. It works on the Messages API, on two platforms: the Claude API and Claude Models on Google Cloud (Anthropic managed). Managed Agents doesn't offer it. Each request needs a beta header value, either `server-side-fallback-2026-07-01` or `server-side-fallback-2026-06-01`. In the Python SDK it goes in `betas`:

```python
response = client.beta.messages.create(
    model="claude-opus-5-6",
    max_tokens=1024,
    fallbacks="default",
    messages=[{"role": "user", "content": "How do I prevent buffer overflows in C?"}],
    betas=["server-side-fallback-2026-07-01"],
)
```

If your model or platform isn't supported, client-side fallback, where the SDK does the retry, is the alternative.